# Timeline of an app at a company limited to billing customers

The stages below follow one OAuth app using Linked billing, a beta feature of Claude Platform OAuth in which customers pay for Claude API usage through their own Claude organizations. The company passes Claude API access on to its customers, and Anthropic has limited it to billing customers, as it does with some such organizations.

**Creation.** The developer registers the app. Acceptance of the Linked Billing Beta Terms happens at this step, before any customer links.

**While the status is Testing.** The limit means each model request must be charged to a linked user profile, the record that represents a customer. The team creates a profile with `access_type` set to `passthrough` and links it to the organization that owns the app. Billing that profile is permitted during **Testing**. An `application` profile would be refused with `linked_billing_required`, as would a request that bills no profile.

**After the status changes.** The same self-linked requests now fail with `linked_billing_required`. The allowance exists for **Testing** only, and every other status removes it.

**With customers linked.** An engineer suggests pointing the regression suite at a real customer's profile. That isn't allowed. A customer may be charged only for usage it directs, meaning what the customer and its users cause in the product. Tests, evaluations, and work done for other customers count as the operator's own usage. The Claude API can't check this and may well accept the request, so the company has to enforce the rule itself.